# Two sets of administrators behind Claude for Google Workspace

Claude for Google Workspace is an extension that adds a Claude sidebar to Google Docs, Sheets, and Slides and edits the open file directly. It is in beta for Pro, Max, Ultra, Team, and Enterprise plans. In an organization, control over it is divided between the Google side and the Claude side.

**Google Workspace admins govern access.** They decide who may install or use the extension, through two mechanisms: allowlisting it in the Google Workspace Marketplace, or installing it for people as an admin. Access can be scoped to the whole domain, to groups, or to organizational units. An uninstall from the Admin console takes Claude away from everyone. When an organization blocks Marketplace apps that are not allowlisted, a member who tries to install sees "This application is not allowed by your administrator." That block is a Google setting, and the remedy is for the Workspace admin to allowlist Claude or admin-install it.

**Claude admins govern what the sidebar offers.** They choose the connectors, skills, and models available to members, and the sidebar inherits those choices from the Claude organization. A member picks a model from the selector at the bottom of the sidebar, choosing among the same models that the plan offers in Claude.

**Users sign in with a Claude account.** SSO works if the organization uses it. API keys and cloud-provider sign-in are not supported. Someone who earlier signed in to a Claude add-in with an API key, Amazon Bedrock, Google Vertex AI, or a gateway gets the message "Claude for Google Workspace needs a Claude account."

The division shows whom to ask: a blocked install goes to the Google Workspace admin, and a missing connector, skill, or model goes to the Claude admin.